DatabaseManager is the storage layer in the backend of the email-agent demo's UI State and Components System (anthropics/claude-agent-sdk-demos repository). It provides persistent storage in SQLite for UI state, meaning the structured data that the demo's components display and manipulate. It sits beneath UIStateManager, the backend part that handles template discovery, hot reload and database operations.